# Worked example: denying a shell command in the assistant-ui quickstart

A user of Anthropic's assistant-ui quickstart, a spreadsheet analyst running on Claude Managed Agents, asks a question about a CSV, and the analyst decides to use the shell. This trace follows the request from event to screen and back.

**Step 1: the session stops.** `bash` carries `permission_policy: always_ask` in `agents/spreadsheet-analyst.md`, so the command is not executed. The session emits `agent.tool_use` and parks:

```
session.status_idle { stop_reason: { type: "requires_action", event_ids: ["sevt_..."] } }
```

**Step 2: the event becomes UI.** The app's reducer, which converts session events into assistant-ui messages, stamps `approval: { id }` onto the tool-call part and sets the message status to `requires-action`. assistant-ui needs nothing more to draw its approval gate. This follows the pattern used for other structured events: `agent.message` appears as streamed text, a `web_search` result as source cards, and an `edit` as a diff.

**Step 3: the user decides.** The terminal card displays the exact command above Allow and Deny buttons. Deny accepts an optional note. If the user reloads at this point, the buttons return, since the pending request sits in the event log and not in browser state.

**Step 4: the click is sent.** The user denies and writes a note:

```json
{ "type": "user.tool_confirmation", "tool_use_id": "sevt_...", "result": "deny",
  "deny_message": "Not on this box." }
```

`tool_use_id` holds the event id of the tool-use. Two clicks made at about the same moment travel in one batched send, because racing sends can be rejected mid-resume.

**Step 5: the agent continues.** The quickstart's README says that the denial arrives as the tool's result, so the agent adjusts instead of retrying.